Claude Fable 5 performs particularly well with a memory system, meaning a place where the model writes down lessons from previous runs and consults them in later ones. The storage does not need to be elaborate. A Markdown file that the model can write notes to is enough, as long as those notes are available for Claude Fable 5 to reference when a new run begins.